A science journalist asked her research assistant to look up recent studies on soil microbes and got fresh links back. She is curious about who actually ran the lookup: her own browser, Anthropic, or another company.

In the Claude Science desktop app, the answer involves two parties. The app sends web search queries to Anthropic, over TLS and signed in with the member's Claude account. Anthropic's web search service then runs them through a third-party search provider. That provider is listed among Anthropic's subprocessors, so she can look at the list at anthropic.com/subprocessors. No organization setting exists for web search in the app. The standalone app has since closed, with access ending on December 16, 2026 (January 8, 2027 for Enterprise), and Claude Science is now in Claude.